The `request completed` log line from `mcp-proxy`, the proxy of a Claude Enterprise MCP tunnel, also tells you when verification has not passed. There are two such outcomes. One is that the log has no line for the test tool call. The other is that the line's `status`, your MCP server's response, is neither `200` nor `202`, leaving aside a `401` before sign-in, which is normal. In both cases, the next step is to find where the request failed.